League, a healthcare software company, ships AI agents inside its member experiences and scores each one's performance with an internal system. CEO Dan Galperin told Anthropic that the hardest problem League's engineering team handed Claude was building a system that reads those scores and rewrites a poorly scoring agent's prompt itself. Previously an engineer had to rewrite the prompt by hand and guess at the fix. Galperin said a failing agent now gets its prompt rewritten automatically.